Only finished captions are saved in the partner-built Zoom plugin's Windows Video SDK transcription example. A check on the `isFinal` field of the incoming `TranscriptionMessage` guards the save, so messages that are not final skip it:

```cpp
if (msg.isFinal) {
    SaveTranscript(msg.speakerName, msg.text);
}
```

This check is the body of a lambda that the example marks as the place to process transcription, for instance by saving to a file or analyzing the text. The `MyDelegate` constructor hands the lambda to `SetMessageHandler`, a method of the example's `TranscriptionManager` class.